Cloning an item in an event platform is handled by separate tools for each item type in one Claude marketplace connector. A whole event corresponds to `clone_event`, a campaign to `clone_campaign`, a form to `clone_form` and a seating chart to `clone_seating_chart`. Two more, `clone_block` and `clone_section`, are named for blocks and sections. These six tools belong to the RSVPify connector for Claude.